**Budget spent overnight, run timed out by morning**

A long job in Claude Managed Agents (beta) uses up its session budget late in the evening. Its dynamic workflow runs aren't ended: every open one pauses, and those not idle already each emit `workflow_run.status_idle`. If nobody acts for hours, the runs may still be lost, because pausing might not stop a run's lifetime from elapsing. A run that outlives its lifetime while paused ends with the error type `timeout_error`.